**The four route steps, in order**

The procedure for adding a route to a Claude Enterprise MCP tunnel has four steps:

1. Check the proxy's server certificate.
2. Map the name to the server.
3. Check the proxy settings.
4. Apply the change to the running tunnel stack.

Carry out the full set on each cluster or host that runs the tunnel stack. In an Argo CD deployment, automated sync must be turned off for these steps.